Take a Messages request of 31 MB, which the first-party Claude API accepts under its 128 MB limit. It also fits the 32 MB that Microsoft Foundry, Claude Platform on AWS, and Claude Models on Google Cloud (Anthropic managed) support for Messages and Token Counting. It is too large, however, for the 30 MB limit of Claude Models on Google Cloud (Google managed) and for the 20 MB limit of Amazon Bedrock. These per-platform request size limits should be confirmed in each platform's documentation, which holds the current numbers.